**Tenant-wide revocation on M365 MCP Server for Claude**

**Revoke permission**, applied to a write scope on the **M365 MCP Server for Claude** app in Microsoft Entra, turns off the matching write actions for the tenant. The change affects two groups: users of the remote Microsoft 365 connector in Claude Desktop on 3P, and claude.ai users in the same tenant. Write scopes are Microsoft Graph permissions such as `Files.ReadWrite.All`. The person making the change needs the Cloud Application Administrator or Application Administrator role in Microsoft Entra.